Last year an administrator at a travel company set small spending caps on Claude, meant only for overflow after staff used up what their Standard and Premium seats included. The contract renews next month, and she assumes the caps can stay as they are.

Leaving them unchanged could lock people out. Her seat-based Claude Enterprise plan is moving to the usage-based single Enterprise seat. Usage credits are what let people on a seat-based plan keep working past their seat's included limits. After the move, spend limits count all usage, not just usage credits, so a low limit can quickly block users. Before the move, she should open Organization settings > Usage and review the organization, group, and individual spend limits. Owners, Primary Owners, and custom roles with the Billing permission set to "Can manage" can set them.